**Finding your own organization's usage**

When several organizations in a Claude for government tenant are funded by the same billing account, they all spend from one common balance. A drop in that balance can come from any of them, so it does not tell an owner how much their own organization used. To see usage for your organization specifically, open the Analytics page.